**Showing a "what was done" note at the end of an agent task**

*Our internal dashboard has a box for a short account of each task Claude completes with tools. Half the time there's nothing to put in it. Is there wording that fills it?*

There is. Claude's latest models are less verbose than earlier ones, so they might skip the verbal summary after a tool call and move straight on to the next action. If your application needs that visibility, request the recap in the prompt:

```text
After completing a task that involves tool use, provide a quick summary of the work you've done.
```

Some models differ from the general defaults. Claude Fable 5.1 and Claude Fable 5.2, for instance, can write few progress updates during long tool work, so check your model's prompting guide as well.